**`gateway.config.routes` on Helm, Argo CD and `kubectl apply`**

`gateway.config.routes` holds the routes of a Claude Enterprise MCP tunnel deployed with Helm, Argo CD or `kubectl apply`. An OAuth authorization server gets an entry there beside the MCP servers:

```yaml
gateway:
  config:
    routes:
      docs: http://docs-mcp.example.corp:8080
      auth: https://sso.example.corp:8443
```

Add it on each cluster that runs the tunnel stack, and turn off Argo CD's automated sync while you do. A route exposes each path on its internal host and port to Claude and to any process that can reach the proxy, so an address serving only the OAuth endpoints is preferable.